Avoiding incomplete uploads is partly a matter of timing when Zoom Video SDK writes cloud recordings straight into your Amazon S3 bucket: deletions should be carried out during off-peak hours. The partner-built Zoom plugin for Claude, in Anthropic's knowledge-work-plugins repository, includes this advice in the security best practices of its guide to Bring Your Own Storage (BYOS).